**Q: Coming from prompt writing, I like wrapping things in tags. Can the summary line in my Agent Skill's `SKILL.md` use something like `<usage>...</usage>`, and how long can it run?**

That summary line is the `description` field in the YAML frontmatter of `SKILL.md`, and XML tags aren't allowed in it. Write it as plain text. For custom Agent Skills uploaded through the Claude API, the field has three constraints: it can't be empty, it can't exceed 1,024 characters, and it can't contain XML tags.

The wording matters because the description, along with the Skill's name, is the metadata placed in the system prompt when you list the Skill in a Messages API `container`.

```yaml
---
name: expense-report
description: Formats expense data into the company's monthly report template.
---
```